**Confirming a budget removal and reading total cost**

After removing the budget from a Claude Managed Agents session, a developer can confirm the change by watching for an event carrying `budget: null`. That event is `session.updated`, which is sent when an update alters one or more fields and includes just those fields. A field missing from it was left unchanged by that update. To learn how much the session has consumed overall, the developer reads cumulative usage and tracked list cost from a different event, `session.usage`.